A failed task in a Claude Code cloud session right after a sign-out doesn't mean that the session has ended. Work under way at the time, or begun shortly afterward, may fail while the session itself carries on, on Anthropic's infrastructure and in self-hosted environments alike. New sessions also keep appearing from routines that a schedule or GitHub events trigger. A Claude Enterprise organization sees this outcome from both sign-out routes: the **Sign out everywhere** action and the Admin API's beta `POST /v1/organizations/users/{user_id}/sign_out`.